**`POST /v1/messages` and `POST /v1/messages/count_tokens`**

`POST /v1/messages`, titled Create a Message in the Claude API beta reference, takes a structured list of input messages with text content, image content or both, and the model generates the next message in the conversation. `POST /v1/messages/count_tokens`, titled Count tokens in a Message, counts the number of tokens in a Message.

```
POST /v1/messages
POST /v1/messages/count_tokens
```